# Is "Deploying Claude Enterprise with Confidence" the Right Course for You?

This guide helps you decide whether to take the Claude Academy course "Deploying Claude Enterprise with Confidence: The five decisions that shape your rollout."

**What is your role?** The course suits you if you are leading your company's rollout of Claude Enterprise or assisting with it, and if you are the person who will keep it running afterward.

**What stage are you at?** Three starting points all fit. You may be ahead of provisioning, in the middle of a pilot, or rebuilding a setup.

**What does your week look like?** The intended learner visits the admin console every week. Typical tasks there are opening connectors, reading the analytics dashboard, choosing which team gets access next, and revisiting spend caps. If that list describes your work, you match the audience.

**Do you need background knowledge?** No. The course assumes no prior exposure.

**Do you need Owner access?** Owner access to your Claude Enterprise organization helps, because it lets you work along as you learn. You can finish the course without it.

**How much time does it take?** Plan for about 2.5 hours. The course consists of 14 lessons and 1 quiz, and it offers a completion badge.